**Clients whose API key was a bearer token already**

For some Anthropic SDK clients, the switch to `Authorization: Bearer <key>` that comes with Claude API version `2026-10-21` is nothing new, since their API key was a bearer token in earlier releases. The Bedrock clients belong to this group. Ruby has `Anthropic::BedrockMantleClient`, PHP has `Anthropic\Bedrock\MantleClient`, and Python has `AnthropicBedrockMantle`. Go configures the key in `bedrock.MantleClientConfig`, C# in `MantleAwsClientOptions`, and TypeScript in `@anthropic-ai/bedrock-sdk`. Java has two such builders, `BedrockMantleBackend` and `BedrockBackend`.